**How to clean up crypto data with the Summ connector**

The Summ connector, available on the Claude marketplace, links an AI assistant to an account on Summ, a crypto tax reporting service. One possible order of work, drawn from the capabilities its listing describes, runs as follows.

1. **Bring in the sources.** Six of the connector's tools have names that concern sources and accounts: `connect_exchange`, `connect_wallet`, `find_integration`, `get_account_import_url`, `get_import_instructions` and `get_accounts`.

2. **Check the import.** Ask the assistant to confirm that an import has finished syncing. The listing places this check before relying on the numbers.

3. **Look through the transactions.** The assistant can search and filter transactions, and that search reaches every connected source, exchange and chain.

4. **Find the problems.** Ask the assistant for reconciliation issues, the gaps and inconsistencies in the record, and work through them with it. The listing's examples are unpriced transactions, negative balances and missing purchase history.

5. **Fix records in bulk.** The assistant can bulk edit transactions, changing many at once. If a change doesn't land the way you expected, the connector provides an undo path.

Each of these requests goes to the assistant in plain language.